Users of a screen magnifier, macOS Zoom for example, can have Claude Code show a terminal cursor that stays visible. The cursor tracks the caret in the input area and moves with the highlighted row in menus and panels like `/plugin` and `/config`. This behavior is switched on by setting the `CLAUDE_CODE_ACCESSIBILITY` environment variable to `1`.